No choice of model takes a worker deployment out of beta. A team could point one agent at `claude-haiku-5-5` and another at `claude-opus-4-8`, and the process that polls the queue on the team's own host would be a beta feature in both cases. That uniform status describes the prebuilt self-hosted workers of Claude Managed Agents, whose API is listed as Beta for "All models" on the Claude API and Claude Platform on AWS.